Aisha, a freelance consultant, has been hired to move a retailer's data into CockroachDB. She works in Claude Code and wants to know whether any ready-made help exists for the migration tooling before she plans the job from scratch.

The CockroachDB plugin for Claude Code has a group of skills for this, under the domain called onboarding and migrations. Its marketplace listing says these skills cover MOLT fetch, replicator and verify. They belong to the 22+ structured skills, spread across 9 operational domains, that ship with the plugin. To get them, Aisha installs the plugin:

```
claude plugin install cockroachdb
```

She then sets the connection environment variables for the cluster: COCKROACHDB_HOST, COCKROACHDB_PORT, COCKROACHDB_USER, COCKROACHDB_PASSWORD and COCKROACHDB_DATABASE.